A data engineer has a nightly reporting job ready to go. It only lacks a credential for reading cost across the agency's organizations in Claude for Government, so she sits down with the tenant administrator to make one.

They need a tenant usage key (beta), which lets a script read usage and estimated cost across organizations through the Analytics API. Once the **Tenant usage keys** setting is on under **Settings > Config**, the administrator does this in the tenant admin portal:

1. Open **Settings > Admin API keys**.
2. Under **This key can read**, select **Usage and cost reports**.
3. Enter a name and click **Create key**.
4. Copy the key and store it somewhere safe.
5. Click **Done**.

The order of the last two steps matters, because the full key is shown only once.